Yusuf builds booking forms for a dental clinic's website and has three small pieces to settle: the submit button, the tiles that show each dentist, and the pop-up that confirms an appointment. He wants to know which settings are worth exposing for each.

The design-playground template of the playground skill, in the Playground plugin (GitHub repository anthropics/claude-plugins-official), lists example topics for playgrounds, the self-contained HTML pages where controls change a live preview. Three of them match his pieces. The button style explorer covers radius, padding, weight, and hover/active states. The card component covers shadow depth, radius, content layout and image, which suits the dentist tiles. The modal/dialog topic covers width, overlay opacity, entry animation and corner radius, which suits the confirmation pop-up. Yusuf can ask Claude Code for a playground on any of these, adjust the controls, and copy out the prompt.